Binder Gauntlet's back-tests page, part of Anthropic's life-sciences repository, describes the anti-PD-L1 antibodies its ESMFold2 and Protenix screen missed (atezolizumab's Fv, durvalumab's Fv and KN035) as a blind spot of the screen for antibody-loop interfaces, and not as news about the antibodies. The page calls the blind spot patchy rather than uniform, because avelumab and BMS-936559, whose Fvs (variable regions) were built the same way from entries of the same period, were found. Nothing at sequence level in the test explained which Fvs were found.